The project-artifact skill, part of anthropics/claude-plugins-official, counts a GitHub pull request's unresolved review threads through GraphQL only. Claude counts the nodes that have `isResolved: false` in this selection:

```
repository.pullRequest.reviewThreads(first:100){nodes{isResolved}}
```

REST is ruled out because, according to the skill, it miscounts: threads that have been resolved still carry top-level comments. The count is gathered for each open PR that is worth a row on the status page.